**I updated a Bundle's instructions, but Claude is still following the old ones in Slack**

*The update request to the Claude Tag API went through fine and the response showed my new text. Yet in a session that was already going, nothing changed. Did the update fail?*

Most likely it succeeded, and you're seeing the expected timing. When you change the instructions of a Bundle (a named set of access with optional instructions for Claude, attached to Slack channels or workspaces), the new text goes only to sessions that start after the update. A session that was already running doesn't receive it. To check the new wording, test in a session that begins after your request. The Claude Tag API is in beta and available only to Claude Enterprise organizations.